Readers looking for an alternative to Anthropic's older prompting course are given two names: Claude Academy (https://academy.claude.com) and "Prompting best practices." These referrals come from the warning at the top of the README for the Prompt Engineering Interactive Tutorial, a course that is unmaintained and whose GitHub repository, anthropics/prompt-eng-interactive-tutorial, will be archived on or after December 21, 2026.